**Frequently asked questions: attaching documents to a Claude request in Go**

*Is there a separate constructor for each kind of document?*
No. The Anthropic Go SDK has one generic helper, `anthropic.NewDocumentBlock`, and it accepts any source type. A source is a small struct that says where the document's content comes from. `Base64PDFSourceParam{Data: ...}` carries a PDF inline as base64, `URLPDFSourceParam{URL: "https://..."}` points at a PDF by address, and `PlainTextSourceParam{Data: "..."}` carries plain text.

*Do I have to say that the file is a PDF?*
The `MediaType` and `Type` fields are auto-set. Filling in `Data` or `URL` on the source struct is all that the caller does.

*Can I put the bytes I read from disk straight into `Data`?*
Not for a PDF. The `Data` field of `Base64PDFSourceParam` expects a base64 string, so the raw bytes are encoded first with `base64.StdEncoding.EncodeToString(pdfBytes)` from Go's standard library.

*Does my question need a message of its own?*
One user message can hold both. Pass the document block to `anthropic.NewUserMessage`, then a text block with the instruction:

```go
b64 := base64.StdEncoding.EncodeToString(pdfBytes)

msg := anthropic.NewUserMessage(
    anthropic.NewDocumentBlock(anthropic.Base64PDFSourceParam{Data: b64}),
    anthropic.NewTextBlock("Summarize this document"),
)
```

*What changes if the PDF is already online?*
Only the argument to the helper. Replace the base64 source with `anthropic.URLPDFSourceParam{URL: "https://..."}` and drop the encoding line. The call to `NewDocumentBlock` and the text block after it stay as they were.